**One trusted issuer after express admin setup**

A customer workspace trusts exactly one issuer once express admin setup from Claude finishes, and Enterprise Managed Auth (Team and Enterprise plans) is switched on for it. Any further issuers, in products that permit them, are entered by administrators through the product's admin settings. The single issuer arrives as `ema_issuer` in a `PUT` request, and the workspace is the one the access token belongs to. Products with tenant IDs answer like this:

```json
{"aud_tenant": "your-tenant-id"}
```

The component that does this work is the connector's setup endpoint.